**Pointing a Claude plugin skill at a bundled script**

A skill in a Claude plugin can ship with code, for example this Python file saved as `scripts/total.py` beside the skill's `SKILL.md`:

```python
import csv
import sys

with open(sys.argv[1], newline="") as f:
    total = sum(float(row["amount"]) for row in csv.DictReader(f))
print(f"{total:.2f}")
```

The script adds up the `amount` column of a receipts CSV file and prints the total. For `SKILL.md` to refer to it, the instruction reads `python3 ${CLAUDE_SKILL_DIR}/scripts/total.py receipts.csv`. The script's path is written under the variable `${CLAUDE_SKILL_DIR}`.